A business journalist covering a company before its results wants two sets of numbers side by side: what analysts expect it to earn, including how much they disagree, and what it actually reported in past years.

These come from different tools on LSEG's LFA MCP Server, the server behind the LSEG Financial Analytics Plugin. The forward-looking side is `qa_ibes_consensus`, which returns IBES analyst consensus estimates for EPS (earnings per share), revenue, EBITDA and DPS (dividends per share). Each estimate comes with analyst count, dispersion and high/low ranges, which show her how many analysts contribute and how far apart they are. The backward-looking side is `qa_company_fundamentals`, which returns reported company financials, meaning income statement and balance sheet metrics, as historical fiscal year data. She draws forecasts from the first tool and reported figures from the second.